A batch job that runs on a customer's own Claude API key becomes your expense after you retire that key, because Message Batches can't bill a customer. The same holds for Claude Managed Agents and for billable code execution. If Anthropic has limited your organization to billing customers, paying yourself isn't an option either, since all three features are unavailable to it. These limits come with Linked billing, part of the Claude Platform OAuth beta, and are a cost to weigh before migrating a customer.